**Q: If a request asks for zero output tokens, does it still count as touching the prompt cache? It feels like a no-op.**

It counted in Anthropic's August 26, 2026 runs on Claude Fable 5.1. Those runs sent keep-alive requests, meaning the unchanged prompt prefix with `max_tokens: 0`, to keep the 5-minute prompt cache from expiring during pauses. Every keep-alive request that was answered refreshed the cache, and its response reported no output tokens. The word "answered" matters, since the result covers only requests that got a response. The earlier runs on August 23 had sent their keep-alive requests with `max_tokens: 1` instead.